An engineer at a knitting-pattern assistant has a two-part plan: put the original default key back on a Google Cloud Storage bucket, then disable the key a teammate swapped in by mistake. The bucket is customer-owned storage for Enterprise Frontier Safeguards (beta) on Claude Platform, and attaching it to a workspace has been failing since the swap.

The first half of the plan is right, done this way:

1. Apply again from the same folder the setup was applied from, with the same values.
2. Check that the plan destroys nothing.
3. Send the Admin API attach request again.

The second half is a mistake. Objects written while the swapped-in key was the default remain encrypted with that key, so it has to stay enabled even after the original default is restored.